# Permission controls in Claude Code managed settings

Managed settings are the Claude Code settings that a platform team deploys through mobile device management (MDM) or the admin console. An engineer's own settings files, project files and `--settings` values can't override a value set there. The permission controls of such a policy look like this:

```json
{
  "permissions": {
    "deny": [
      "Read(.env*)", "Read(./secrets/**)",
      "WebFetch", "Bash(curl *)", "Bash(wget *)"
    ],
    "allow": [
      "Bash(git *)", "Bash(make build)",
      "Bash(make test)", "Bash(make lint)"
    ],
    "disableBypassPermissionsMode": "disable"
  },
  "allowManagedPermissionRulesOnly": true,
  "disableAutoMode": "disable"
}
```

The `deny` list keeps Claude's file tools out of the project's `.env` files and its `./secrets` folder, and by default it keeps sandboxed commands out of them as well. It also blocks the WebFetch tool and the usual `curl` and `wget` commands. The `allow` list works in the other direction: the named `git` and `make` commands run with no prompt.

Claude Code normally adds entries from an engineer's own settings to a managed list. `allowManagedPermissionRulesOnly` ends that for permission rules by making managed settings their only settings source. Allow, ask and deny rules in an engineer's or a project's settings are ignored, and so is `--allowedTools`. The `--disallowedTools` flag keeps working, since it can only restrict.

Two further keys remove permission modes. `disableBypassPermissionsMode` sits inside the `permissions` object and stops anyone from entering `bypassPermissions` mode. `disableAutoMode` sits at the top level and takes auto mode out of the Shift+Tab cycle. A session that would have begun in auto mode begins in Manual mode (`default`), whether `--permission-mode auto`, a settings file or the built-in default selected auto. Plan mode is affected too: approving a plan offers auto-accept edits instead of auto mode.